**`workflows: {"type": "enabled"}` on a coordinator (Claude Managed Agents, beta)**

This setting in the `multiagent` block turns on dynamic workflows. A coordinator whose work splits into independent pieces should have it alongside its roster of subagents, plus a `system` prompt line stating when to start a workflow run. A run handles work with many pieces, such as hundreds of documents, better than a roster does. Python SDK arguments for `client.beta.agents.create`:

```python
system="Delegate independent sub-questions to copies of yourself. When a request needs dozens of sources read, start a workflow run that reads them in parallel and combines the findings.",
multiagent={"type": "multiagent_20261001",
            "subagents": {"type": "enabled", "predefined_agents": [{"type": "self"}]},
            "workflows": {"type": "enabled"}},
```